**Listing Claude memory stores with a gcloud access token**

An access token from the gcloud command line can authorize a request that lists Claude memory stores through Google Cloud. The token is placed in the `Authorization` header, while the project and workspace are written into the URL path from the variables `ANTHROPIC_GOOGLE_CLOUD_PROJECT` and `ANTHROPIC_GOOGLE_CLOUD_WORKSPACE_ID`:

```bash
curl https://claude.googleapis.com/v1/projects/$ANTHROPIC_GOOGLE_CLOUD_PROJECT/locations/global/workspaces/$ANTHROPIC_GOOGLE_CLOUD_WORKSPACE_ID/invoke/v1/memory_stores \
    -H "Authorization: Bearer $(gcloud auth application-default print-access-token)" \
    -H 'anthropic-version: 2026-10-21' \
    -H 'anthropic-beta: agent-memory-2026-07-22'
```

That command is how the beta List Memory Stores operation is called on Google Cloud (Anthropic managed).